A developer who maintains an online store runs the same checks by hand after every change Claude Code hands back: she opens the page, clicks around, and looks for errors. She would like to stop being the only one who does this.

The Claude Code team recommends encoding those manual steps as a SKILL.md file, which defines a skill, so that Claude can check more of its own work end-to-end. Improving this verification step also reduces the number of turns a task takes.

Two details shape how she writes it. The skill should include tools or connectors that let Claude see, measure or interact with the result. And the checks should be quantitative where possible, because the team says that the more quantitative the checks are, the easier it is for Claude to self-verify. "Zero new errors or warnings" in the browser console is one such check.